Amara started Claude Code on a large refactor before leaving the office. The next morning she found it had stopped ten minutes in, waiting for her to approve one command, and nothing else had been done.

The Boolean setting `permissions.denyInsteadOfPrompting` is meant for sessions where nobody is there to answer. When it is `true`, Claude Code denies a tool call that would otherwise wait on a permission prompt, and the turn continues. It requires Claude Code v2.1.319 or later. It is unset by default, which is why the call needing approval prompted her.

She adds it to her user settings, `~/.claude/settings.json`, since a repository can't set it for her:

```json
{
  "permissions": {
    "denyInsteadOfPrompting": true
  }
}
```

Before leaving, she still answers the workspace trust dialog and any project MCP server approval, because a session can wait on those even with the setting on.